Two of the ten official libraries for building Model Context Protocol (MCP) servers and clients carry the Tier 3 label in the 2026-07-28 MCP documentation: Kotlin and PHP. MCP sorts its official SDKs into tiers using maintenance commitment, protocol support and feature completeness as criteria. Kotlin's tier differs from Java's, since the Java SDK is Tier 2, so the two should not be assumed to share a classification.